**List organization users after a removal**

List organization users, in the Claude Compliance API, shows a person only while that person is an active member of the organization. Removal drops the record from the results immediately. The history is kept elsewhere: the Activity Feed still returns the former member's activity for the full retention window, indexed by the same `user_...` ID that the user list reported before the removal.